Classmethod, a Japanese cloud integrator, was working at the time of Anthropic's customer story to take AI-powered development tools beyond its own engineering team and make them accessible to its clients. It was also sharing AI-driven development know-how and deployment strategies to help other Japanese companies move to AI-augmented engineering. Its stated vision was for small teams to match the productivity of much larger organizations with Claude Code.